**"blocking because Git Bash wasn't found"**

*A tool call got stopped in Claude Code and the hook message includes `blocking because Git Bash wasn't found`. I didn't write any rule to block that call. What happened?*

That text appears on Windows, and it tells you two things about your hook, the user-defined command that Claude Code runs at a set point in its lifecycle. First, Claude Code didn't find Git Bash on your machine. Second, the hook failed or timed out, and that failed or timed-out hook blocked the tool call. The block in this case comes from the hook's failure on a Windows setup where Git Bash wasn't found, which is why you see it without having written a rule for that call.